A `409` carrying `memory_path_conflict_error` while pre-loading a Claude Managed Agents memory store (public beta, persistent text documents) means that a memory already exists at the requested path. Nothing was replaced, and the response's `conflicting_memory_id` identifies the occupant. Pre-loading is optional and puts reference material in place ahead of the first session. The Python SDK call for it takes the store ID as its first positional argument and is named `memories.create`:

```python
client.beta.memory_stores.memories.create(
    store.id,
    path="/formatting_standards.md",
    content="Dates are ISO-8601.",
)
```